**Retrospective: we shipped `max` effort without measuring it**

*What happened.* Our advice feature calls the Claude API. When we adopted Claude Opus 5.5, we set effort to `max` for the whole route. Effort is the setting that decides how many tokens Claude spends on a response, and we assumed the top level was the safe choice. Nobody compared it with a lower level.

*What we should have known.* Anthropic ran one short advice prompt three times per level on Claude Opus 5.5. At `xhigh` the responses took 655–722 output tokens, with 234–275 thinking tokens. At `max` they took 3,352–6,835 output tokens, with 2,958–6,427 thinking tokens. That puts `max` at about 5–10 times the output tokens of `xhigh`. Our prompts, or another model, would give different counts, but the guidance is general: `max` costs much more and belongs only where a gain has been measured. We had measured nothing.

*Contributing cause.* We treated an effort level as meaning the same thing on every model. It does not, because each Claude model has its own calibration for effort.

*Actions.*

1. Run an effort sweep (the same request sent at each level the model supports) whenever we adopt a model, and again whenever we tune a route.
2. Feed the sweep real requests from our app instead of a sample prompt.
3. Have a reviewer read the answers from each level, since token counts and timings cannot show whether a reply got better.
4. Keep `max` on this route only if that review shows a gain over `xhigh`.